**Done with the org admin work. How do I get `ant` back to normal before applying my `anthropic_beta_agent` changes?**

Reactivate a workspace login. The `org:admin` login made `admin` the active profile, but Managed Agents resources in the beta Anthropic Terraform provider need a Claude API credential that acts in one workspace. Activate the profile that `ant profile list` marked `*` before the admin login:

```bash
ant profile activate <profile>
```

If no profile was marked then, or the marked one was `admin` itself, activate another workspace login instead. When you have no workspace login at all, create one:

```bash
ant auth login --profile default
```